Deprecation warnings in the Anthropic TypeScript SDK aren't governed by the log level. They can show up at any level, `'off'` included. For warnings about a deprecated model or `thinking` setting, the SDK calls `console.warn`, and it does so even when you have configured a custom logger.

```typescript
const client = new Anthropic({
  logLevel: "off" // no log messages, but deprecation warnings can still appear
});
```